**List plugins and short pages**

List plugins (`GET /v1/organizations/plugins`) in the Claude Enterprise Plugins API might return fewer than `limit` rows, or no rows, while the `next_page` cursor is still set. A short or empty page is therefore not always the last one. The list iterators in every SDK except PHP allow for this, as does the CLI except with `--format raw`: both request the next page while `next_page` is set. In PHP and cURL, request each page yourself and pass its `next_page` as `page`.